Tomás, a data engineer, is planning a migration in a Code session in Claude Desktop on 3P. He is in Plan mode, and he notices that Claude looked something up through his company's MCP server without asking him first.

This comes from the Auto mode safety classifier, which reviews Claude's actions and blocks those it judges risky. While Auto mode is available, the classifier also decides shell commands in Plan mode. In Claude Desktop 20.12914.0 or later, it also decides, in Code sessions in Plan mode, calls to tools of your MCP servers and built-in connectors that the server marks as read-only. If the classifier allows the call, Claude uses the tool without asking the user.

If Tomás's team wants a prompt for a particular read-only tool, their configuration can set that tool to `ask`, and Claude then doesn't use it without asking.